An IT administrator at a law office has been asked to write a one-page note on what a new Claude add-on can do with the firm's legal files. He wants the full inventory of actions before he writes anything.

The add-on is LawY, a plugin in the Claude marketplace for working with LawY matters and documents from Claude. Its LawY MCP server provides 11 tools:

```
add_document
create_folder
list_granted_documents
list_granted_folders
list_granted_matters
move_document
read_document_text
read_original_document
request_document_upload
search_granted_documents
update_existing_document
```

These are the tools shown on the LawY listing, and he can copy the names into his note exactly as written. For a summary line, he can say that the server lets users read, write and move documents within their matters.